The same status code, `409`, appears three times in a shipyard's release log for its welding-checklist plugin, each time for a different reason. The developer needs the tool to tell them apart.

When the Claude Enterprise Plugins API refuses a served-version change (`POST /v1/organizations/plugins/{plugin_id}`) with `409`, the `error_code` identifies the conflict:

- `scan_pending`: content scanning is on and members cannot be served this version. A `400 scan_failed` also rejects a version that cannot be served.
- No `error_code`: an upload to this plugin or another served-version change is still in progress. Retry shortly.
- `skill_name_taken`: the plugin is in the library marketplace, and the version contains a skill whose name an organization skill now uses.

The name clash needs a decision from someone. Choose another version, upload a version with the skill renamed, or remove the organization skill in claude.ai.